`StringEquals` and `aws:SourceArn` are the two places where a key policy for customer-managed encryption keys (CMEK) on Claude Platform on AWS can list workspaces. To bring in another workspace, add it to each list the policy has before attaching the AWS KMS key. Its compartment ID goes in the `StringEquals` entry:

```json
"StringEquals": {
  "kms:EncryptionContext:anthropic:compartment_uuid": ["<COMPARTMENT_UUID>"]
}
```

Its full workspace ARN goes in each `aws:SourceArn` array, in this form:

```text
arn:aws:aws-external-anthropic:<REGION>:<AWS_ACCOUNT_ID>:workspace/<WORKSPACE_ID>
```

Keep every workspace the key is already attached to in each list.